Analysis, reports and drafts can be delegated from Claude to the Toffu agent without giving that route any power over live accounts. A task passed this way cannot alter an ad account, publish content, send a message or edit Toffu's settings. If the work suggests a change, the user receives a draft and puts it into effect through a `propose_*` tool followed by `apply_change`. The Toffu plugin tool that performs this handoff is `send_message`.